# Code Review: Moving a Go Service to a Claude 4.7 or Later Model

This review covers a pull request for a Go SDK service that generates frontend code through the Claude API. The author changed the model name and left everything else as it was.

**1. Blocking: `BudgetTokens` is still set.** This field is how the Go SDK spells the extended thinking parameter `budget_tokens`. C# uses the same `BudgetTokens` form, while the Java and PHP SDKs write `budgetTokens`, so sibling services in those languages need a search too. Sending the parameter to Claude 4.7 or any later model produces a 400 error.

**2. Blocking: choose the replacement thinking setup.** Starting with Claude 4.6, the recommended move is from extended thinking to adaptive thinking. Where this service used a token budget to decide how much Claude thinks, it should now set effort, which governs thinking depth.

**3. Blocking: the final assistant message is prefilled.** The service writes the opening of Claude's answer into the last assistant turn so that the model continues from it. Claude 4.6 models and Claude Mythos Preview were the first to drop support for this, and the target model is past that point. Please remove the prefill and migrate to an alternative.

**4. Suggestion: the prompt undersells the task.** It currently reads:

```text
Create an analytics dashboard
```

Modifiers, words that request more detail and quality, can raise what Claude delivers. Consider:

```text
Create an analytics dashboard. Include as many relevant features and interactions as possible. Go beyond the basics to create a fully-featured implementation.
```

The ticket also calls for animated charts. Request the animations by name in the prompt, as with any specific feature you want from a current Claude model.